Elena, a QA engineer on macOS, has configured Claude Code's sample blocking script `block-rm.sh` to check the shell commands skills run while loading. She wants proof that it works, without risking a real deletion.

Her hook is on the `PreSkillShellCommand` event (Claude Code v2.1.332 or later), which runs before these injected commands. On macOS or Linux, a throwaway skill tests it safely. She creates `.claude/skills/hook-test/SKILL.md` with a single line:

```
!`echo 'rm -rf'`
```

This is a read-only command that needs no approval and deletes nothing, since it only prints text. She then starts a session in her terminal and types `/hook-test`. When the hook is working, she sees:

```
Not run in /hook-test: echo 'rm -rf' (blocked by hook: Destructive command blocked by hook)
```